A command whose policy the host cannot fully enforce is not run under a weaker policy, nor handed to the srt-win backend, when the Anthropic Sandbox Runtime (srt) uses its experimental MXC backend on Windows. MXC's probe tests the policy at the start of every call, and the call throws `backend_unsupported` if any part is unenforceable. Violation attribution and network lists for individual commands behave as on other backends, since `commandId` and `commandText`, known from `wrapWithSandboxArgv()`'s options, are also accepted by `spawnSandboxed()`.